**Delivered Content and the Path Forward: Comparing Two Outputs of Learn with Coursera**

Learn with Coursera is a Claude marketplace plugin that serves as an AI learning advisor, and it requires the Coursera connector for catalog search and content delivery. After its opening diagnostic questions, it produces two different outputs.

**The first output is a resource.** The plugin searches Coursera's catalog and delivers content suited to the learner. Four kinds are possible:

- a structured course
- a hands-on project
- a short video
- a live roleplay session

**The second output is a direction.** After the content has been delivered, the plugin maps a personalized learning path forward. The learner's professional context and goals are what this path is based on. The plugin's final step, named Path Finder, reviews course curricula, validates fit for the learner's role, and recommends a concrete next step.

**Timing separates the two.** The resource comes first, and the learning path follows delivery.

**They also differ in what the learner receives.** Delivery hands over something to learn from, in one of the four formats listed above. Path Finder hands over a recommendation with supporting detail: ratings, key topics, and a reason why the course fits that learner's specific situation.

**The work behind each is different as well.** Delivery rests on matching catalog content to the needs found in diagnosis, whereas Path Finder examines curricula and checks them against the learner's role.